**Q: What is the "prefix check", and which Claude models can hit it?**

It applies to models with preserved thinking: Claude Fable 5.1 and 5.2, Claude Mythos 5.1 and 5.2, Claude Opus 5.5 and 5.6, Claude Sonnet 5.5 and 5.6, and Claude Haiku 5.5. On these, changing the system prompt, the tools, or an earlier message can make the thinking after that change invalid. The request then fails the prefix check, and the Claude API can return a 400 error.

Three habits avoid the failure. Leave everything you already sent as it was. Add any update to tools, instructions, or context at the end of the conversation. Keep that update in place on later requests.